**`match: {}` as the guaranteed default policy on a Claude apps gateway**

`match: {}` is the catch-all matcher for managed policies in a Claude apps gateway's `gateway.yaml`. Added last, it guarantees a default policy. Without it, an authenticated user who matches no policy falls back to the gateway's defaults: every model in the catalog and no managed settings. The catch-all is also the right place for organization-wide deny rules, since a group policy matches only those users whose token carries that group.